Years ago a legal department settled its own view on accepting electronic signatures from directors and wrote it into its practice profile. The entity manager wants drafts to respect that view, and he wants to see what legal checking was actually done.

The `/written-consent` skill, in the corporate-legal plugin of Anthropic's claude-for-legal repository, provides for both. If `~/.claude/plugins/config/claude-for-legal/corporate-legal/CLAUDE.md` records a house position on one of the state-law consent questions (unanimity, notice, signature form, or charter and bylaw overrides), the skill tells Claude to apply it and to note the legal backstop being relied on. It also has Claude add a short "State-law notice" block to the output, summarizing what was confirmed or flagged, "so the user isn't left wondering." He can read that block to separate confirmed points from those awaiting attorney verification.